**When a downgrade of the Agent Proxy's Claude Code is acceptable**

Undoing an update is the only reason to put an earlier Claude Code under a self-hosted Agent Proxy. If an update has to be reversed, a rollback returns the proxy to the older version. In every other situation, leave the proxy's Claude Code at its current version or update it to a newer one. Since a Claude Code release determines the proxy version through its pin, this rule is how operators of the self-hosted Agent Proxy avoid unplanned downgrades.